**My service pins an Anthropic Go SDK release older than 1.72.0. Can I still put my Managed Agents toolset on the `auto` permission policy?**

Upgrade first: the `auto` policy requires Go SDK 1.72.0 or later. After that, set it on the agent toolset's `DefaultConfig` when you create the Claude Managed Agents agent. `PermissionPolicy` is a union type, and filling its `OfAuto` field with an empty `BetaManagedAgentsAutoPolicyParam` selects `auto`:

```go
DefaultConfig: anthropic.BetaManagedAgentsAgentToolsetDefaultConfigParams{
    PermissionPolicy: anthropic.BetaManagedAgentsAgentToolsetDefaultConfigParamsPermissionPolicyUnion{
        OfAuto: &anthropic.BetaManagedAgentsAutoPolicyParam{},
    },
},
```

That field belongs to `anthropic.BetaManagedAgentsAgentToolset20260401Params`. With `auto` in place, a tool call can pause for your approval, so the loop that streams session events has to answer it. Answer `deny` on unwatched runs, and never `allow` every paused call.